**Q: SWE-bench Pro is public, so couldn't Claude models have memorized it? If so, why trust Anthropic's cost comparisons at all?**

Memorization is a real concern, and Anthropic checked for it. A model judge found strong signs of recall, meaning reproduction of task content from training, on some problems in this coding benchmark. Anthropic then recounted its caching, model, effort, upgrade and re-run comparisons without those problems.

Every comparison kept its direction, and every tie stayed a tie. Score gaps moved by less than 2 points, and no cost ratio changed by more than 11% of its value.

The recount doesn't rule out a recall effect, because models might also have seen the problems that the judge didn't flag. Use the comparisons as a guide and confirm them on your own tasks.